**Q: As operator, I figured only I could pick the OAuth scope that agents ask for. Is that not how workload authorization grants behave?**

By default it isn't. On a self-hosted Claude Managed Agents server, every caller that holds a role can create agents and vaults, and through them choose the scope that gets requested. So with workload authorization grants (beta), where your server swaps a signed JWT for an agent's access token, the limits are set by the authorization server that protects the MCP server. Look closely at how its rules are written: a rule that is broader than a single agent lets other agents in as well, including agents that any caller with a role has created.